The official MCP Registry codebase is not designed for self-hosting, and the registry maintainers cannot provide support to people who run it themselves. Forking the code is possible, but whoever forks it must maintain and operate the result independently. The MCP Registry is the centralized metadata repository for publicly accessible Model Context Protocol (MCP) servers, and it is currently in preview.